Someone who wants Claude to ring a phone number, turn a recording into text, or read a written passage aloud as audio can do all three through a single connection. The Claude marketplace lists a plugin for these jobs, and the calling, transcription and narration become available to Claude after the user connects it. That plugin is Speko.